The founder of a small bakery-ordering startup has polished screens for her app, but they are only pictures. Her co-founder has no screens at all for a second feature, just a paragraph of notes. Both want something people can click through.

Figma Make, a Figma product powered by Claude, covers both starting points. It creates interactive prototypes or apps from descriptions or from existing Figma designs. The co-founder can type a prompt describing what he wants, and the founder can copy her mockups from Figma Design into Make. According to Anthropic's case study on Figma, Claude then transforms the input into a fully functional prototype with complex logic, animations and responsive behaviors. Holly Li, product manager for Figma Make, summarized it this way: "You can either start from scratch or start with an existing design that you've created in Figma."